**Code review: a rate-derivation script for the Usage and Cost Analytics API**

The pull request adds a script that computes effective Claude API rates by dividing cost by tokens. It currently groups its two reads like this, and sets `ending_at` to the current time:

```
GET /v1/organizations/analytics/usage?group_by[]=model
GET /v1/organizations/analytics/cost?group_by[]=model
```

**Comment 1, date range.** The current time is the wrong end point. Both `starting_at` and `ending_at` belong on UTC midnights. In addition, each endpoint returns a `data_refreshed_at` value, and `ending_at` must not be later than whichever of the two is earlier.

**Comment 2, grouping.** Grouping by `model` alone is too coarse. Add `service_tier` to both requests. If this organization's prices differ by `context_window`, `speed` or `inference_geo`, include those in both requests as well.

**Comment 3, priority traffic.** Once `service_tier` is present, filter out rows whose tier is `priority`. Their token cost is reported as zero, so keeping them distorts the result.

**Comment 4, matching cost to tokens.** The cost request needs `token_type` as a further grouping. Its values are the names of the token fields in the usage response, which tells the script which count to divide by.

**Comment 5, long prompts.** Some models are priced differently depending on prompt length, listed on Anthropic's Pricing page as long context pricing. For those, compare the script's output with the Pricing page before relying on it.

Suggested groupings:

```
GET /v1/organizations/analytics/usage?group_by[]=model&group_by[]=service_tier
GET /v1/organizations/analytics/cost?group_by[]=model&group_by[]=service_tier&group_by[]=token_type
```